**Q: Call-out from my Zoom Windows Meeting SDK app failed with phone error 6 while people were waiting for the host. Is the missing host the reason?**

It is. Phone error 6 is `PhoneFailedReason_Block_No_Host`, which means the call-out was blocked before the host joined. It is one of three phone error codes that report a blocked call in the partner-built Zoom plugin's Windows troubleshooting guide (anthropics/knowledge-work-plugins, SDK v6.7.2.26830). The other two give different reasons. Code 7, `PhoneFailedReason_Block_High_Rate`, means the call was blocked due to high cost. Code 8, `PhoneFailedReason_Block_Too_Frequent`, means it was blocked due to high frequency. Despite the word "rate" in its name, code 7 refers to cost.